An empty list and a missing field mean different things when you audit replayed thinking blocks in the Claude Messages API. With the beta header `thinking-binding-controls-2026-08-01`, a thinking-capable model always returns the report: `[]` for a request in which no block was dropped or failed, and one entry for each block otherwise. Without that header, the report does not appear at all and drops happen silently, so its absence tells you nothing. Look for it in the response body at the same level as `usage`, under the name `input_transformations`.